Eight to 15 hours per case is how long paralegals at an Ohio-based firm spent assembling medical chronologies and adding up bills by hand. Inconsistent records made the job harder, since three providers might record one visit in three different ways, as EvenUp's Principal Machine Learning Engineer Emre Yamangil noted. Personal injury cases depend on demands, negotiation sheets, discovery responses and medical summaries that are correctly formatted, factually airtight and written in the firm's tone, and this manual burden is the problem that EvenUp's AI platform was brought in to address.